The `tool_use` stop reason is the condition for executing a strict tool call streamed from the Claude API. A strict call's block can remain open with only part of its input, so a response that stopped for any other reason should not trigger the tool. An open block also has to be kept out of the conversation going forward: don't include it in the next request you send.